Claude Cowork, a version of Claude that runs multi-step tasks for a user, starts from a described outcome. The user states the result wanted, for example "build me a quarterly planning deck" or "compare these five vendor proposals." Claude then plans the steps, executes them, and delivers something tangible across the user's files and tools. Anthropic's product guide for Claude Cowork gives both of those example requests.